A technical writer adds an "Investigate" link to a project README so that contributors can open Claude Code with one click. After she pushes the change to GitHub, the page shows only the word "Investigate" in ordinary text. It can't be clicked, and the address has vanished.

Her link is a Claude Code deep link, a URL with the custom `claude-cli://` scheme, and the Markdown syntax isn't at fault. Some Markdown renderers allow only `http` and `https` links and strip every other URL scheme. GitHub does this in READMEs, issues, pull requests, and wikis, so this source:

```markdown
[label](claude-cli://...)
```

renders as just `label`, with no link and the URL removed.

A clickable deep link needs a platform that allows custom URL schemes. On GitHub and similar renderers, she can show the URL in a code block so readers can paste it into their browser's address bar.